**`BetaInferenceDataPrivacyUpdateParam`**

`BetaInferenceDataPrivacyUpdateParam` is the object that carries inference data privacy changes in the Claude platform's beta Workspaces API. Those changes cover where the Workspace's retained inference data and transcript copies go, and whether Anthropic's human review applies. Any member that is omitted from the object stays unchanged. A member cannot be set to null.